# Troubleshooting: Low Cache Reads in a Claude API Agent Loop

**Symptom.** Prompt caching is enabled, yet on a warmed-up loop `cache_read_input_tokens` does not dominate `input_tokens`, or `cache_creation_input_tokens` matches the whole conversation instead of about one turn. Trust these usage fields over a code review, and look again after each change to prompt assembly.

**Rule out causes that are not cache-breakers.** Input made mostly of payload unique to each request can never cache, and misses among concurrent batch requests are an artifact of that concurrency. Neither case has a fix. If the prompt is short and the model changed recently, check its length too, because each model has its own minimum cacheable prefix.

**Look for a cache-breaker,** meaning a mid-task change that defeats the cached prefix:

- dynamic content placed above a `cache_control` breakpoint
- `thinking` or top-level `effort` changing between requests, either of which should be treated as a cache restart
- a structured-output format being set or altered
- a switch of `speed`, or a changed task budget
- any context-editing pass
- a thinking block dropped by the API, which changes the messages cache from that block on
- a different model, since caches are per-model

**Localize it.** On platforms that offer cache diagnostics, use it first. Put a `diagnostics` object on every request. The first request carries this fragment:

```json
{"diagnostics": {"previous_message_id": null}}
```

Each later request sets `previous_message_id` to the previous response's `id`. The `diagnostics` object in the response then reports where the two requests diverged, with no need to log payloads. On other platforms, diff consecutive request payloads instead.